A founder has a working demo, a few months of slow progress behind him, and no launch date. He asks whether an AI coding tool has changed the pace for a team as small as his.

Kindora's experience is one reported answer. The company, which builds funder prospecting tools for nonprofits, began development in April 2025 with a hired developer helping. In July 2025 co-founder Justin Steele tried Claude Code, and the pace changed. Anthropic's case study says Kindora moved from working prototype to launched beta in weeks after adopting it, with the beta launching in August.

The measure of the gain is Steele's own. "It just changed everything," he said. "We pushed 10 times more code than before, with fewer errors."